**Q: When a Zoom project touches auth, an SDK and events all at once, in what order is Claude supposed to bring in the plugin's skills?**

The Query Routing Playbook in the partner-built Zoom plugin (Anthropic's knowledge-work-plugins repository) sets this sequence:

1. Start with `zoom-general` for triage and architecture.
2. Add `zoom-oauth` if any protected resource access is required.
3. Select one primary runtime or API skill: `zoom-meeting-sdk`, `zoom-video-sdk` or `zoom-rest-api`.
4. Add event and media skills, `zoom-webhooks`, `zoom-websockets` or `zoom-rtms`, based on requirements.

A fifth step says to keep the chain minimal. The playbook's sample handoff for an embedded meeting experience follows this order: `zoom-general`, `zoom-oauth`, `zoom-meeting-sdk`, `zoom-webhooks`.